**Q: New to this library. Hovering over `client.messages.create()` shows `APIPromise` rather than a plain promise. Does that buy me anything?**

It gives you access to the HTTP layer. Most methods in the Anthropic TypeScript SDK return an `APIPromise`, which you can await normally for the parsed result. It also has two methods that expose the raw `Response` from `fetch()`, which is useful for reading headers:

- `.asResponse()` returns the raw `Response` without reading its body.
- `.withResponse()` returns the raw `Response` together with the parsed data.

Neither one hands you a failed response to inspect. When the Claude API returns an error status, both methods throw an `APIError`, and that error's `status` and `headers` properties hold the response's status and headers.